**Briefing for managers: repeated flaws in Anthropic's Level 2 security workshop**

*Subject.* Two exercises in Anthropic's "Claude for Security Leaders, Level 2" workshop deal with flaws that occur more than once. Both use a practice app.

*Repeats that a scanner has already reported.* The backlog exercise starts from a scanner backlog, the findings awaiting attention. Attendees check that backlog against the code and group repeats by root cause. They then rank what matters with the help of their threat model and finish by assigning owners.

*Repeats elsewhere in the app.* The exercise called "hunt the variants" begins with a finding, which attendees turn into a Semgrep rule. They then see Claude search the whole practice app for every other place the same flaw lives and rank what it finds.

*How the two differ.* The backlog exercise collects many findings into groups that share a cause, while the variant hunt expands from one finding to the other locations of the same flaw. Each involves a ranking.

*Whom to send.* Anthropic aims the workshop at security staff across levels. Individual contributors such as engineers, analysts and architects fit, and so do managers, directors and VPs. Their field may be DevSecOps, cloud and infrastructure security, security operations, security engineering, or application and product security. The audience also extends outside the security team, to engineering leaders who own the security of their code.